`3.24.0` applies to both dependencies when a project pairs `anthropic-java` at that version with a cloud platform artifact, because the Anthropic Java SDK requires the two versions to match. The rule covers `anthropic-java-foundry`, `anthropic-java-bedrock`, `anthropic-java-vertex`, `anthropic-java-aws` and the beta `anthropic-java-google-cloud`. A Maven project reaching Claude through one of these platforms repeats the `version` value below in the cloud artifact's entry.

```xml
<dependency>
    <groupId>com.anthropic</groupId>
    <artifactId>anthropic-java</artifactId>
    <version>3.24.0</version>
</dependency>
```